"Gold" means the reference answers an eval scores against, and gold derived from a model under comparison is a top-severity defect in an audit of a Claude API eval. Reachable ground truth, where the correct answers can be accessed by the system being tested, holds the same rank. Neither is filed with issues that merely add noise. Both are likely to make the results actively misleading, so they belong among the findings that an audit report puts first.